**How a pod's Claude API credentials stay current while its Kubernetes token rotates**

A Kubernetes `serviceAccountToken` projection writes a fresh JWT to its mount path and rotates it before `expirationSeconds` elapses. An application calling the Claude API through the Anthropic SDK picks up the rotated JWT, because the SDK goes back to the file each time it exchanges the JWT for an access token. Renewal of that access token is automatic too. This behavior is the SDK's support for Workload Identity Federation, and it applies when the federation environment variables are set in the pod, including `ANTHROPIC_IDENTITY_TOKEN_FILE`, which holds the token's path.